A ski resort's guest chat returns this 400 `invalid_request_error` from the Claude API on some questions:

```text
`web_fetch` tool use with id `srvtoolu_01HxbWnMRmbWyMfUtJKC45rA` was found without a corresponding `web_fetch_tool_result` block
```

The developer's first idea is to build the missing block by hand. That isn't the fix, since `web_fetch` is a server tool and the API produces its result.

The failing turns are ones where Claude directly called `web_fetch` for an avalanche bulletin together with the resort's own lift-status function. The API postponed the fetch until the function's `tool_result` came back. The chat's follow-up message held that result plus a trailing text reminder, and content after the results ends the assistant turn with the fetch still unanswered.

Remove the reminder so the message has only `tool_result` blocks, keep the same `tools`, and save extra input for a separate user message once the turn completes.